**Q: Where does the earnings preview file end up, and what's it called?**

Phase 8 (Output) of the earnings-preview-single skill, in the S&P Global plugin of Anthropic's financial-services repository, gives Claude three steps. First, it writes the complete HTML report to the current working directory under the name `earnings-preview-[TICKER]-YYYY-MM-DD.html`, where `[TICKER]` is the company's ticker and the rest is a date. Second, it opens the file in the browser:

```
open earnings-preview-[TICKER]-YYYY-MM-DD.html
```

Third, it tells the user that the file has been created and summarizes the key findings.